**Code review: a TypeScript handler for MCP notifications**

This hand-written TypeScript handler belongs to a Model Context Protocol (MCP) client targeting the 2026-07-28 specification. `subscribed`, `reread` and `refreshPrompts` are the application's own helpers.

```typescript
function onNotification(msg: any) {
  const meta = msg.params._meta;
  if (msg.method === "notifications/prompts/list_changed") refreshPrompts(meta);
  if (msg.method === "notifications/resources/updated") {
    if (subscribed.has(msg.params.uri)) reread(msg.params.uri);
  }
}
```

**Comment 1: `params` is not always guaranteed.** The schema declares `params` as optional, with type `NotificationParams`, on `notifications/prompts/list_changed` and `notifications/resources/list_changed`. The first line throws when it is missing, so write `msg.params?._meta`. On `notifications/resources/updated` and `notifications/subscriptions/acknowledged`, `params` is required, with types `ResourceUpdatedNotificationParams` and `SubscriptionsAcknowledgedNotificationParams`.

**Comment 2: reading `msg.params.uri` directly is fine.** `ResourceUpdatedNotificationParams` requires `uri`, a string holding the URI of the updated resource. Its other field, `_meta` of type `NotificationMetaObject`, is optional.

**Comment 3: the exact-match test can drop real updates.** The reported `uri` might be a sub-resource of the resource the client subscribed to, and `subscribed.has` would miss that case. The server sends this notification only for resources the client opted in to through `resourceSubscriptions` in its `subscriptions/listen` request, so an unfamiliar URI should not be discarded on a string mismatch alone.

**Suggested test fixture:**

```json
{
  "jsonrpc": "2.0",
  "method": "notifications/resources/updated",
  "params": {
    "_meta": {
      "io.modelcontextprotocol/subscriptionId": "listen-1"
    },
    "uri": "file:///project/src/main.rs"
  }
}
```